**Which caching mode does a support chat need?**

A customer support chat on the Claude API resends its history each turn and benefits from a breakpoint on the newest turn. First check whether anything demands hand-placed `cache_control` markers: a one-off ending on every prompt, parts that change on different schedules, a mix of 1-hour and 5-minute lifetimes, a turn that adds over 20 positions, or a model or platform that rejects the top-level field. With none of those present, the breakpoint can be left to automatic caching, which needs no bookkeeping.